**The token that still works after the session ended**

Hana is testing her artifact store. She saves the credential from a Claude Code session, waits until the session is over, replays it, and is surprised that her verification code accepts it. She looks for a list of cancelled tokens to poll.

There is none to find. For Claude Code self-hosted environments (public beta on Team and Enterprise plans), verification of `CLAUDE_CODE_SESSION_ACCESS_TOKEN` is offline. Her service checks the signature against the public keys at Anthropic's JWKS endpoint, and a token that passes stays valid until its `exp`, whatever has happened to the session since. Anthropic doesn't publish a revocation feed for session tokens. The default lifetime is four hours, and the maximum is eight.

Hana designs around this by bounding whatever the store derives from the token. Upload credentials carry only the access a coding session needs and expire at `exp` or earlier.